**"This promotion is not available for your account" for active Claude subscribers**

When "This promotion is not available for your account" appears for a person who currently pays for Claude, it indicates that the active paid subscription makes that person ineligible for the promotion. Claude coupons and promotions are generally meant for users trying a paid plan for the first time, and an active subscriber is already past that point. The same error also appears for people whose paid subscription lies in the past.